**Q: I'm new to Claude Code and keep retyping `/project` every morning so my usage lands under the right claude.ai Project. Can it remember? And how would I undo that later?**

Add `--save` in the terminal. Claude Code then keeps the Project for later sessions started in the same folder:

```text
/project 4b1d7e2a-9c3f-4e8a-b6d1-2f5a7c9e0b13 --save
```

Sessions in other folders of the repository can use the saved Project too, and the command's confirmation tells you which ones do.

To stop using the Project, run `/project clear`. If you saved it, remove it from the same folder where you saved it:

```text
/project clear --save
```

The `/project` command requires Claude Code v2.1.345 or later and feature-flag fetching, and it is available on Enterprise plans, depending on your organization's data and compliance setup.